Checking past orders and portfolios from a Coinbase account inside Claude is covered by five tools. Portfolios have two of them, `coinbase_portfolios_get` and `coinbase_portfolios_list`. Orders have three: `coinbase_orders_fills`, `coinbase_orders_get` and `coinbase_orders_list`. All five belong to the Coinbase connector, a read-only integration listed in the Claude marketplace on claude.com, so the order tools are for viewing and not for placing trades.